**Q: scVI training diverged on one dataset and gave NaN loss on another. Same problem?**

They are listed as separate problems in the scVI/scANVI troubleshooting table of the scvi-tools skill, part of Anthropic's bio-research plugin. When training diverges, the table names a learning rate that is too high as the cause, and the fix is to reduce the learning rate and increase `batch_size`, an argument of `model.train`. A NaN (not-a-number) loss is attributed to bad data instead, so the suggested step is to check for cells or genes whose values are all zero.